**Questions and answers on setup checks against an EFS S3 bucket**

These answers apply to the CloudFormation template for a customer-held Amazon S3 bucket used with Enterprise Frontier Safeguards (EFS) on Claude Platform.

*Which role handles "Test setup"?*
The verify role, `anthropic-efs-${RoleDigest}-verify`, which also serves later checks. It reads bucket settings: location, versioning, lifecycle, encryption, public access block, ownership controls, object lock, request payment, replication, metrics, inventory and policy, plus tags and the Intelligent-Tiering configuration. It can list `inventory/*` and `safeguards-data/inventory/*`.

*Why does the policy mention `transcripts/test-setup/`?*
The transcripts role has a source identity (a label for the session's job) reserved for the setup check, `anthropic-efs-transcripts-check`. Such a session writes a probe, lists its versions and deletes it, and it can do so nowhere except `transcripts/test-setup/*`. The probe write must use SSE-KMS with the stack's key and include `If-None-Match`.

*How can these roles use the KMS key?*
The verify, transcripts and review roles may call `kms:GenerateDataKey` and `kms:Decrypt` only by way of S3 in the stack's region:

```yaml
Condition:
  StringEquals:
    kms:ViaService: {"Fn::Sub": "s3.${AWS::Region}.${AWS::URLSuffix}"}
```

A separate statement, `DescribeBucketKey`, gives the verify role `kms:DescribeKey` on the same key.

*Where are the key, region and roles identified once the stack exists?*
In the stack outputs. `KeyArn` gives the key that encrypts the bucket, `BucketRegion` the region of bucket and key, `BucketName` the bucket, and `TemplateVersion` reads `"2"`. The roles appear as `VerifyRoleArn`, `TranscriptsRoleArn`, `ReviewRoleArn`, `IngestRoleArn`, `ReadRoleArn`, `MaintenanceRoleArn` and `MediaErasureRoleArn`.